A mobile team lead, Aisha, wants Claude to pick up the broken dependency bumps that `renovate[bot]` opens in her github.com repository, but she isn't sure where to name the bot or how to spell it.

The place is a file that PR Steward reads. PR Steward is the Claude feature that pushes commits to pull requests and attempts to fix failing checks. On the default branch, she creates `.claude/skills/steward/SKILL.md` if the repository has none, then adds a `steward:` block to its front matter, the settings between the `---` lines. The front matter has to start on the file's first line. If the file already has front matter, she adds only the block:

```yaml
steward:
  bot_authors: ["bot:renovate"]
```

Each entry in `bot_authors` is `bot:` followed by the login without `[bot]`, so `renovate[bot]` is written `"bot:renovate"`.